A systems administrator at a university lab is clearing out credentials from a Claude Tag Bundle. Most deletions go through, but one keeps coming back with HTTP 400, and he has rechecked the identifiers three times.

The response body explains it. In `error.details.error_code` he finds `credential_read_only`. The Claude API's beta Delete Bundle Credential endpoint (`DELETE /v1/organizations/claude_tag/bundles/{bundle_id}/credentials/{credential_id}`) returns this code, with status 400, when the credential is read-only. A read-only credential is one that is changed in claude.ai, so that is where he should turn for this one.

In his script, the sensible handling is to catch `credential_read_only`, record the credential's `apc_` identifier, and flag it as something managed in claude.ai. He should match on the code itself, since `bundle_attachment_not_supported` and `bundle_on_call` also use status 400 on this endpoint.